**A colleague says only Compliance Access Keys can read Claude's Activity Feed. True?**

*We have another kind of key and would rather not create a new one for this.*

Your colleague is mixing up key type and scope. For the Activity Feed in the Compliance API, the deciding factor is the `read:compliance_activities` scope: any key that carries it can call `GET /v1/compliance/activities`. Check whether your key has that scope.

The stricter rule your colleague has in mind applies elsewhere. Apart from the Activity Feed, the Safety Case endpoints, and reading a flagged message, Compliance API endpoints do require a Compliance Access Key with the relevant scope. Organizations on Claude Platform on AWS or Claude Models on Google Cloud (Anthropic managed) don't create these keys and read the feed with their platform's credentials.